Only the picture seemed worth sending back. A marina's berth-booking automation received a click and a screen capture from Claude in one turn, ran both, and replied with just the image. The next call came back as an `invalid_request_error`.

Under the computer use toolset (`computer_toolset_20260801`), the Messages API rejects a request that leaves any `tool_use` block unanswered. Each block needs its own `tool_result`, matched by `tool_use_id`, and all of them belong in the next `user` message:

```json
{
  "role": "user",
  "content": [
    { "type": "tool_result", "tool_use_id": "toolu_01WkoTUvSHDzTBu2xnGk8Ep8",
      "toolset_name": "computer", "content": [{ "type": "text", "text": "OK" }] },
    { "type": "tool_result", "tool_use_id": "toolu_017nJn3RgSCkTMwuZDb4uUov",
      "toolset_name": "computer",
      "content": [{ "type": "image", "source": { "type": "base64",
        "media_type": "image/png", "data": "iVBORw0KGgo..." } }] }
  ]
}
```

A loop that reads only the first block of a response fails in the same way on its next call, so iterate over every block.